A briefing pack ahead of every client meeting is what the wealth-management vertical of Anthropic's `anthropics/financial-services` repository gets from its Claude Managed Agent template. A client ID and an event ID go into the steering event `Briefing pack for <client-id>, meeting <event-id>`, which directs the session. Of the three worker subagents, profiler and news-reader have no `Write` tool, leaving pack-writer as the single worker that does. The template that combines these parts is `meeting-prep-agent`.